**`upstream.tls` trust settings for the MCP tunnel proxy**

`upstream.tls` contains the two proxy settings that handle certificate authority (CA) trust for a route with an `https://` internal URL in a Claude Enterprise MCP tunnel. `include_system_cas` suits a public CA or a CA that you added to the proxy's image:

```yaml
upstream:
  tls:
    include_system_cas: true
```

`ca_file` suits any other private CA. Set it to a bundle that holds the CA and is mounted in the proxy's container. When the bundle has CAs in it already, leave them there.